**Since the thread remembers my setup, can follow-up requests drop `model`, `max_tokens` and `cache_control`?**

Keep sending them. When you drive a Claude Messages API message thread (beta) by hand in Python, the continue request (the one that sends only new messages) repeats the fixed fields of the create request that opened the thread. `system` is what differs: it belongs on the create request only.

```python
# create
client.beta.messages.create(
    model="claude-opus-5-6", max_tokens=16000, cache_control={"type": "ephemeral"},
    system=SYSTEM, messages=history + new_messages,
    thread={"type": "create"}, betas=["message-threads-2026-08-12"],
)
# continue
client.beta.messages.create(
    model="claude-opus-5-6", max_tokens=16000, cache_control={"type": "ephemeral"},
    messages=new_messages,
    thread={"type": "continue", "previous_message_id": previous_id},
    betas=["message-threads-2026-08-12"],
)
```

Notice that `model`, `max_tokens` and the top-level `cache_control` match in both calls. `tools`, like `system`, stays off the continue request.